Honeylove, a customer of the support operations platform Assembled, saw productivity and efficiency gains after 5 months of using Assembled Assist, the Claude-based AI agent and copilot. Anthropic's case study of Assembled reports three figures for Honeylove: solves per hour increased by 54%, escalations decreased by 20%, and CSAT (customer satisfaction score) for AI-powered responses increased by 18%.